An events agency wants Claude to summarize client email and find contracts, but the director does not want it sending mail or changing files yet. Lucía, the tenant administrator, sees `Mail.Send` on the approval screen and hesitates.

She is setting up the remote Microsoft 365 connector for Claude Desktop on 3P, which Anthropic hosts. Its admin consent screen lists write permissions, such as `Mail.Send` and `Files.ReadWrite.All`, alongside the read permissions. Selecting **Accept** approves the whole list for every user in the tenant, which makes write actions available to every remote connector user.

To keep the connector read-only, or to limit write actions to specific users, Lucía follows this order: she accepts the consent screen, then revokes the write scopes, and only afterwards deploys the Claude Desktop configuration. The Entra admin center lists Anthropic's connector app under **Enterprise applications** as **M365 MCP Server for Claude**.